At what point can the cost of a back end's Claude requests land on the customer's organization? Once someone with the Admin or Billing role there has approved the product's OAuth app, and the back end has swapped the one-time code from that approval for OAuth tokens and a connection ID, Anthropic is able to charge the customer's Claude organization for requests made for that customer. This arrangement is Linked billing, available through Claude Platform OAuth while it is in beta.